**Finding the parts of a document that match a question**

To pull the relevant passages out of a report, a program first splits the report by section, turns each piece into a numerical vector called an embedding, and saves those vectors in a vector database. When a question arrives, it embeds the question as well and searches the database for the closest pieces. That sequence of chunking, embedding chunks, storing, embedding the query and searching is the five-step RAG (Retrieval-Augmented Generation) implementation in Claude Academy's course "Claude with Amazon Bedrock".